Amara runs IT training for a small design agency and tracks staff learning in a spreadsheet. One colleague says he has gone through all of AI Fluency for Builders on Claude Academy but has nothing to show for it, and Amara is about to draw up a home-made certificate for him.

The course already provides recognition. A completion badge is added to the learner's account once the learner passes the final quiz of AI Fluency for Builders. The condition is the pass, so her colleague's next step is the course quiz: 8 questions, with a score of 80% or higher needed. After he passes, the badge is added to his own account, and Amara can record the course as finished.